It is ten minutes to the daily stand-up, and the morning summary that Rosa requested is taking longer than she expected. She manages a hotel's events team, and the briefing draws on chat, a task tool and a bookings dashboard. She can't tell which one is holding things up.

The place to look is the progress panel in Cowork, the workspace in Claude where she asked for the briefing. Cowork reaches her tools through connectors, and the progress panel shows in real time which connectors are being queried.

Rosa watches the panel while the briefing runs. Seeing which connector Cowork is working on lets her identify the platform that is the bottleneck, whether that turns out to be Slack, Notion or another connected source.